The same client code that drove a subtitle-free audiobook indexing agent without trouble now hangs after a switch to AWS. No error appears. The session simply makes no progress after the agent tries a built-in tool.

A missing approval path is a likely cause. On the Claude API, calls from the Claude Managed Agents agent toolset (the built-in tools) don't wait for approval by default, so a client written for it might lack this handling. On Amazon Bedrock, where Claude Managed Agents is in beta, that toolset defaults to the `auto` permission policy, or to `always_ask` where `auto` isn't available. A call can wait under both.

A waiting session has no time limit. The client needs code that responds to each confirmation request, one confirmation per request, or that interrupts the session. On AgentCore Runtime, a long wait can outlast the session's container and its files.